Claude Security can be enabled by admins in the admin console, and Anthropic provides a getting started guide that gives the setup steps. The product, which is in public beta for Claude Enterprise, scans a codebase with Claude Mythos 5.1, validates its findings, and suggests patches for a team to review and approve.